While reading through Anthropic's browser-use-demo quickstart, a hobbyist with an unusually wide monitor asks what screen size the automated browser uses and why that size was chosen. The display resolution is set to 1920x1080, a 16:9 aspect ratio, and the README gives the reason as optimal coordinate accuracy. Coordinates matter because the demo's browser tool can target page elements by position as well as by `ref` identifier. The browser viewport is fixed at 1920x1080, and the tool scales coordinates automatically so that clicks and interactions happen at the correct locations. For more options and for coordinate scaling details, the README directs readers to `.env.example`, the same file that is copied to `.env` during setup. The scaling implementation is in `browser_use_demo/tools/coordinate_scaling.py`.